**Manage plugins in the Claude Code VS Code extension, version 2.1.336**

Manage plugins, a view in Claude Code's VS Code extension, was improved in version 2.1.336 (December 3, 2026). When adding a plugin marketplace failed, the view began showing the marketplace's source, and load errors began saying where to look. In the extension's new look, installed plugins also received a switch and a single menu, and they were changed to say when a server fails.